Searching Claude's Rust SDK for a flag or method that streams a tool runner will turn up nothing. The missing piece is larger than streaming: Rust has no tool runner at all, streaming or otherwise. In seven other SDKs that beta helper runs tools when Claude calls them and handles the request/response cycle. A Rust developer covers those jobs in application code instead, using the manual tool-use loop.